**Our LLM gateway doesn't support interleaved thinking. How do I stop Claude Code from sending that beta header?**

Use the environment variable `DISABLE_INTERLEAVED_THINKING` with a value of `1`. Claude Code then leaves the interleaved-thinking beta header off its requests. The variable is useful whenever the LLM gateway or provider you route through does not support interleaved thinking. In Windows PowerShell, set it before launching:

```powershell
$env:DISABLE_INTERLEAVED_THINKING = "1"
claude
```

On macOS, Linux or WSL, the equivalent is `export DISABLE_INTERLEAVED_THINKING=1`. A value set in the shell lasts for that terminal session, whereas the same variable under the `env` key in a `settings.json` file applies every time `claude` runs.